**Questions and answers: responsible AI in the TELUS and Anthropic partnership**

TELUS is a Canadian communications technology company that uses Anthropic's Claude. These answers rest on Anthropic's customer story about TELUS.

**How did TELUS's AI leadership describe the partnership?**
Chief AI Officer Jaime Tatis called it invaluable. Tatis said Anthropic's commitment to building reliable, ethical AI matched TELUS's vision of democratizing AI access while maintaining trust and safety.

**Did the two companies take part in the same international reporting effort?**
Yes. Earlier in the year the story was written, TELUS and Anthropic were both among the first in the world to submit to the Hiroshima AI Process (HAIP) Reporting Framework. They shared approaches and best practices for safe and trustworthy AI development, in alignment with the G7 AI Code of Conduct.

**Which privacy certification does the story report?**
It names ISO 31700-1 Privacy by Design. The certification went to TELUS's GenAI Customer Support tool, described as the world's first to achieve it. That tool is powered by Fuel iX, the proprietary generative AI platform that TELUS built.

**How did ethics shape TELUS's expansion of Claude?**
While TELUS was bringing Claude further into operational areas like finance, planning and program management, it remained guided by a commitment to responsible innovation. That commitment included deliberately picking partners aligned with those ethical standards. Justin Watts, Distinguished Engineer at TELUS, said the company was "rooting for Anthropic" because it believes responsible AI development must win out in the market.